A script or service definition written before Claude Code v2.1.300 can fail to start the Remote Control server on v2.1.300 or later, exiting with code 1. One cause is a leftover sandbox flag after the `remote-control` verb, which produces an error such as this one:

```text
Error: --no-sandbox is not supported by claude remote-control. The flag had no effect and was removed. Remove it from the command.
```

Delete the flag wherever the command is stored, then rerun it. Version 2.1.300 removed both `--no-sandbox` and `--sandbox` from `claude remote-control`; neither had any effect on it.